**Q: I keep seeing "me" where a user ID should go in Zoom API URLs. What is that, and should my user-level OAuth app use it?**

In Zoom REST API paths, `me` is a keyword that substitutes for `userId` or `accountId`, and its behavior depends on the type of app making the request. For a user-level OAuth app it resolves to the authenticated user, and the Zoom Plugin's API Architecture reference says such apps must use it:

```bash
GET /v2/users/me
GET /v2/users/me/meetings
```

Providing a `userId` with a user-level OAuth token causes an invalid token error. The rule is specific to that app type: Server-to-Server OAuth apps must not use `me`, and account-level OAuth apps can use either `me` or a `userId`.